In Claude API usage data, the `iterations` breakdown (`usage.iterations`) matters for any request that ran a server-side step, compaction being one example. The tokens consumed by such a step are itemized there. The accounting rule for these requests is to add up the iterations; relying on the top-level `usage` counts by themselves is not sufficient. A cost profile built from application logs should apply this rule wherever a response carries the field.